A nightly shell script at a freight brokerage sends shipment notes to Claude with plain HTTP calls. No client library is installed, so when the developer decides to adopt the newer API revision, there is no package to upgrade.

Code that calls the Claude API without an SDK picks its API version through the `anthropic-version` request header. Setting that header to `2026-10-21` moves the script off `2023-06-01`. This cURL request to the Messages API uses the new version with the model `claude-opus-5-6`:

```bash
curl https://api.anthropic.com/v1/messages \
  -H "x-api-key: $ANTHROPIC_API_KEY" \
  -H "anthropic-version: 2026-10-21" \
  -H "content-type: application/json" \
  -d '{
    "model": "claude-opus-5-6",
    "max_tokens": 1024,
    "messages": [{"role": "user", "content": "Hello, Claude"}]
  }'
```

The new version brings breaking changes. A Messages request that sends `temperature`, `top_p`, or `top_k`, for example, returns a 400 error under `2026-10-21`. The brokerage developer should fix such cases, test, and release the header change with those fixes.